# The tool-use loop in a Ruby MCP client

The Model Context Protocol (MCP) lets a client program use tools that a separate server program exposes. In the Ruby version of the MCP "Build an MCP client" tutorial (docs version 2026-07-28), the method `process_query` connects those tools to `claude-haiku-5-5` through the Anthropic Ruby SDK.

The method first translates each MCP tool into the Anthropic tool format, which takes three fields:

```ruby
available_tools = @mcp_client.tools.map do |tool|
  { name: tool.name, description: tool.description, input_schema: tool.input_schema }
end
```

Each request to Claude goes through one private helper. The helper includes `tools` in every call, not only the first, so that Claude can go on requesting tools in later turns:

```ruby
def chat(messages, tools)
  anthropic_client.messages.create(
    model: ANTHROPIC_MODEL,
    max_tokens: MAX_TOKENS,
    messages: messages,
    tools: tools
  )
end
```

A response is a list of content blocks, and a `case` statement sorts them by class. An `Anthropic::Models::TextBlock` contributes text to the answer, while an `Anthropic::Models::ToolUseBlock` is a request to run a tool. When a response holds no tool requests, the method returns the collected text. Otherwise the client runs all of the requested tools, builds a `tool_result` block for each one with its `tool_use_id` and `is_error`, and sends the whole set back as one user message.

This cycle repeats at most `MAX_TOOL_TURNS` times, and that constant is 10. Once the cap is reached, the text of the final response is still kept. If that response asks for further tools, the client does not run them and adds "[Stopped after 10 tool-use turns]" to the output, produced from the string `"[Stopped after #{MAX_TOOL_TURNS} tool-use turns]"`.